Less time on repetitive execution and more time on the things that matter to the job is the opportunity Anthropic described as developing for teams that adopt tools like Claude Code. The company made this argument at the close of its January 26, 2026 article about its Growth Marketing team and marketer Austin Lau, an entry in the series called "How Anthropic uses Claude."